About 150, about 60 and about 40 are the sizes of three state Medicaid policy collections that need no login and respond to the curl command-line client, per `state-policy/STATES.md` in the fraud-detection skill of Anthropic's healthcare plugin. The 40 or so are program manuals reached through `/media/pdf/<slug>` wrappers that resolve to dated DOCX files (most) or PDFs, from Missouri's MO HealthNet. The roughly 60 are per-topic PDFs at `/files/modules/<slug>.pdf`, Indiana's IHCP Provider Reference Modules. The largest set, numbered and directly downloadable as PDFs, is North Carolina's Clinical Coverage Policies.